Some custom skills for Claude need particular software packages, for instance Python at version 3.8 or later and pandas at version 1.5.0 or later. The author can state those requirements in the metadata of skill.md, the skill's core file, using an optional field named `dependencies`:

```yaml
dependencies: python>=3.8, pandas>=1.5.0
```

A skill remains valid without this field.